Fatima supports a biotech startup where designers have Google accounts but no command-line tools. She wants them signed in to Claude without installing anything extra or copying a credentials file to each laptop.

She is connecting Claude Desktop on 3P (the desktop app configured for third-party inference) to Claude Models on Google Cloud (Anthropic managed), the Claude API operated by Anthropic and billed through Google Cloud. Claude Desktop gets Google credentials in one of four ways:

- **In-app Google sign-in**: users have their own Google accounts, and the administrator doesn't want to install tools or distribute a credentials file.
- **gcloud sign-in**: users have the gcloud CLI and their own Google accounts.
- **Credentials file**: the administrator distributes a Google credentials file to devices.
- **Helper script**: the organization's own tooling gets Google access tokens.

In-app Google sign-in matches Fatima's case. It needs Claude Desktop 19.28495.1 or later on each device.